**We blocked a single label, and now Claude refuses OneNote content that has nothing to do with it. Did we misconfigure something?**

Your setup is fine, and this is how sensitivity label blocking (beta, Enterprise plans) works. While your blocklist contains at least one Microsoft Purview label, the Microsoft 365 connector refuses OneNote, Loop, and Whiteboard items regardless of their label. The file types that the connector does check against your list are Word, Excel, and PowerPoint files, PDFs, and MP4 videos. Other types, for example text files, images, archives, and email messages saved as files, aren't checked.